**Briefing: claude.ai skills and plugins in Claude Code**

Anthropic's claude.com changelog carries an entry titled "Your claude.ai skills and plugins come with you to Claude Code." It describes a sync between two places where a person uses Claude: their claude.ai account and Claude Code running in the terminal, also called the CLI (command-line interface).

*What syncs.* The skills and plugins that a user has enabled on their claude.ai account now carry over to Claude Code sessions in the terminal.

*The condition.* A terminal session receives them when it is signed in with the same account on which they were enabled. The shared account is the link between the two sides.

*What it saves.* According to the changelog entry, users don't have to install a skill or plugin twice, once for claude.ai and once for Claude Code. They also don't have to keep two copies in step with each other.

*How a synced skill is marked.* Claude Code has a Skills list, and skills that arrived from the account appear there with the label "claude.ai sync". The screenshot in the changelog entry shows that list holding five skills, each carrying the label. Someone reading the list can use the label to recognize a skill that came from their claude.ai account.